**Q: Say I just tell the anthropics/healthcare clinical trial skill that my device is an "AI heart monitor" and nothing more. What sort of follow-up would be appropriate?**

Anthropic's Clinical Trial Initialization Skill uses "AI heart monitor" as its example of a vague device and offers Claude three sample clarifying questions. One concerns setting: "Is this intended for continuous monitoring in a hospital setting, or for home/ambulatory use?" Another concerns what the device detects: "What specific cardiac conditions is it designed to detect (e.g., arrhythmias, heart failure, ischemia)?" The third concerns its role in care: "Is this for initial diagnosis or for ongoing monitoring of known conditions?" The skill allows such questions only when the initial information is unclear, ambiguous or missing critical details.